**Q: We drive Claude Code through the SDK, and the first few telemetry events of a session arrive with no account info. Is there a way to supply it up front?**

There is. Claude Code 2.1.51 (February 24, 2026) added three environment variables that let SDK callers provide account info synchronously:

```
CLAUDE_CODE_ACCOUNT_UUID
CLAUDE_CODE_USER_EMAIL
CLAUDE_CODE_ORGANIZATION_UUID
```

What you are seeing matches the race condition that the release targeted, in which early telemetry events lacked account metadata. Providing the account UUID, the user's email and the organization UUID through these variables eliminated that race. They were added for SDK callers, which is your case, and they need version 2.1.51 or later.